# Worked example: following one Houston question through a ReActAgent

The Claude Cookbook "Multi-document agents" notebook (March 2, 2024) runs this Python call against a LlamaIndex engine whose per-city agents are set up with Claude Opus 5.5 (`claude-opus-5-5`):

```python
response = query_engine.query("Who and when was Houston founded?")
```

The question reached the Houston `ReActAgent`, an agent that alternates reasoning with tool calls and prints each step. Its recorded loop went as follows.

**Thought.** The agent stated that it needed a tool to find who founded Houston and when.

**Action.** It named `vector_tool`. This is a lookup of a specific fact, which is the job of the tool described as "Useful for retrieving specific context from Houston". The agent's other tool, `summary_tool`, was not used.

**Action Input.** The agent tidied the user's phrasing before passing it on, in a dictionary with a single `input` key:

```text
Action Input: {'input': 'Who founded Houston and when was it founded?'}
```

**Observation.** The tool reported that land investors founded Houston on August 30, 1836, and that the city was incorporated on June 5, 1837 and named after Sam Houston.

**Thought and Answer.** The agent decided that it could respond without more tools and wrote the final answer from the observation.

The log also records the traffic behind this exchange. Four POST requests to `https://api.anthropic.com/v1/messages` appeared: one before the first Thought, one after the Action Input, one after the Observation and one after the Answer. So a query that used a single tool call still produced four Claude API requests, and the Boston and Chicago sample queries logged the same count.